# Resuming last week's chat after the bug was patched

A team fixes the code that altered earlier messages, then reopens a stored `claude-sonnet-5-5` conversation. The patch didn't rewrite that stored history, so it still contains the change that invalidated its thinking blocks. Such a conversation needs a setting saved with it and repeated on each request, because the Claude API keeps no record of it from call to call. The setting is `thinking.block_binding.prefix_mismatch_behavior` with the value `"drop_block"`, sent with the `thinking-binding-controls-2026-08-01` beta header. It becomes unnecessary once the history no longer includes the invalid blocks.